One consultant, three clients, and the same request from each: show how much the developers use Claude Code. The clients are a pet-food subscription site, a ferry-ticketing app and a museum audio-guide maker, and each is set up differently.

- **The pet-food site uses the Claude API** through a Claude Console organization. The Claude Code Analytics API is available there, called with Admin API credentials such as a Console Admin API key.
- **The ferry app uses Claude Platform on AWS.** Its Claude Code usage is viewed on the **Usage** page in the Claude Console instead.
- **The audio-guide maker is a Claude Enterprise organization.** Claude Code activity for its claude.ai users is reported by the Claude Enterprise Analytics API, which uses an Analytics API key instead of an Admin API key.

She asks each client about its setup before requesting any key.